**`provider_config` for an AWS external key**

`provider_config` is a nested object on an external key returned by the Claude API's List External Keys endpoint (`GET /v1/organizations/external_keys`). In the example response, which shows an AWS key, it holds four fields: `type` set to `"aws"`, `kms_arn` with an AWS KMS key ARN (Amazon Resource Name), `region` set to `"us-east-1"`, and `role_arn` with an IAM role ARN.

```json
"provider_config": {
  "kms_arn": "arn:aws:kms:us-east-1:111122223333:key/abcd1234-5678-90ab-cdef-000011112222",
  "type": "aws",
  "region": "us-east-1",
  "role_arn": "arn:aws:iam::111122223333:role/anthropic-cmek"
}
```